**Q: Moved a call from `create()` to `client.messages.stream()` and lost my way of reading HTTP headers. What replaces `.asResponse()`?**

Call `.withResponse()` on the stream. The Anthropic TypeScript SDK provides `.asResponse()` on an `APIPromise`, which is the promise that most of its methods return. The `client.messages.stream()` helper returns no `APIPromise`, so that method can't be called there.

```typescript
const stream = client.messages.stream({
  max_tokens: 1024,
  messages: [{ role: "user", content: "Hello, Claude" }],
  model: "claude-opus-5-6"
});
const result = await stream.withResponse();
```

If the request ID was the only header you wanted, the stream exposes it directly. Read `stream.request_id` inside a `text` event handler or after `await stream.finalMessage()`. Messages built from a stream don't carry the `_request_id` property.